**No worktree made in a self-hosted environment**

*Running Claude Code in a self-hosted environment. Got `No worktree was made or entered, because this session didn't start with the repository at <path>`. How do I still work on that repo?*

Pick a route based on whether you want a worktree.

To work without one, ask Claude to `cd` to the repository:

```text
cd to the repository and work there.
```

To work in one, ask Claude to run `git worktree add` and then `cd` to the new worktree:

```text
Run git worktree add, then cd to the new worktree.
```

The message appears because the session didn't start with that repository, and `<path>` is filled in with its location. These two fixes are for self-hosted environments.